**How much freedom is there on the diagnosis side of an eval hillclimb for a Claude app? I've been treating it as the same model critiquing itself and adding more instructions.**

More than that, in two ways. First, the model that reads transcripts and proposes changes doesn't have to be the model under test. Using a stronger model for diagnosis is often worth it.

Second, a proposed change doesn't have to be prose. When a concrete helper script, a code snippet or a worked example would guide the model better than another paragraph of instructions, that is the thing to write. In the `/claude-api hillclimb` workflow, both choices are made freely unless you object, so say so during setup if you want either one restricted.